Priya teaches remote cooking classes through a Windows desktop app she wrote in C++, and she wants captions to begin the moment she enters the room, without pressing a button while her hands are covered in flour.

The partner-built Zoom plugin in the anthropics/knowledge-work-plugins GitHub repository includes a live transcription example for the Zoom Video SDK for Windows that follows this pattern. A delegate is the class that receives SDK callbacks. The example's `MyDelegate` derives from `IZoomVideoSDKDelegate`, creates a `TranscriptionManager` (the example's wrapper around the transcription helper) in its constructor, and starts transcription when the session is joined:

```cpp
class MyDelegate : public IZoomVideoSDKDelegate {
private:
    TranscriptionManager* m_transcription;
public:
    MyDelegate(IZoomVideoSDK* sdk) {
        m_transcription = new TranscriptionManager(sdk);
    }
    void onSessionJoin() override {
        m_transcription->StartTranscription();
    }
};
```

Live transcription must be enabled for the session, and the Zoom account needs the transcription feature.